**Q: My memo came back with red and orange circles. How do I tell Critical from High?**

In the severity scale of the `ip-clause-review` skill, from Anthropic's claude-for-legal `ip-legal` plugin, 🔴 Critical means don't sign without fixing. Its examples are an assignment gap in a document that should have an assignment, an unlimited license where a narrow one was intended, and an exclusive grant where non-exclusive was intended.

🟠 High means push strongly and escalate if the other side won't move. The examples at that level are ambiguous scope, a missing moral rights waiver in a moral rights jurisdiction, a missing further assurances clause, and a narrow indemnity. The difference lies in the instruction: Critical items must be fixed before signing, while High items call for firm negotiation followed by escalation.